**Zoom User Management in the Zoom Plugin's rest-api Skill**

Anthropic's knowledge-work-plugins repository on GitHub includes a partner-built Zoom plugin, a Claude plugin for planning, building and debugging Zoom integrations. Its rest-api skill contains an example document titled "User Management (Create/List/Update)", stored at `partner-built/zoom-plugin/skills/rest-api/examples/user-management.md`. The document is aimed at a recurring group of forum questions, which it sums up as "how do I list users / create users / search users".

Four common tasks define its scope. The first is listing users with pagination, meaning that results are retrieved one page at a time. The second is creating a user. The third is updating a user's type or license, and the fourth is deactivating or deleting users.

Creation is the task that carries a qualification. The document names two cases, custCreate and SSO (single sign-on) users, and says that they vary by account settings. A developer therefore cannot assume that what holds for these cases on one Zoom account also holds on an account with different settings.

Permissions are a separate concern. A scope is a permission granted to an app, and the document warns that many user operations need admin-only scopes. The warning says "many" operations, and it does not list which of the four tasks are affected. For choosing scopes, the same plugin offers the `/setup-zoom-oauth` workflow, which its README describes as the way to pick the auth model, scopes and redirect flow for a Zoom app.